To run a query over Sumo Logic logs that is limited to a time range, aggregates its results or parses them automatically, Claude uses the tool `log-search___runLogSearch`. Time-range filtering, aggregation and auto-parsing together make up the query side of Log Search, one of the capabilities offered by the Sumo Logic plugin in the Claude marketplace.